**Q: I'm new to this. I copied `libvideosdk.so` into my project for the Zoom Video SDK for Linux. Is there any other setup for that library before I run the app?**

Yes, it needs a versioned symlink. A symlink (symbolic link) is a second filename that points to an existing file. The partner-built Zoom plugin's Linux guide lists this one among the required symlinks for runtime setup. Create it inside `lib/zoom_video_sdk`:

```bash
cd lib/zoom_video_sdk
ln -sf libvideosdk.so libvideosdk.so.1
```

The first argument, `libvideosdk.so`, is the real SDK library. The second, `libvideosdk.so.1`, is the versioned name that the link creates. Unlike the guide's Qt5 symlinks, which apply when you use the bundled Qt, this one carries no such condition.